`thinking.type: "enabled"`, the extended thinking setting accepted only on Claude 4.6 and earlier models and Claude Mythos Preview, cannot appear in a `max_tokens: 0` request. The Claude API rejects the combination with an `invalid_request_error`. A `max_tokens: 0` call is the way to pre-warm the prompt cache, and a pre-warm should normally send the same thinking settings as the real traffic. For extended-thinking traffic that match is impossible, because the setting to be copied is one that the pre-warm refuses.